A schema that the requested model accepts may be unenforceable on the fallback model. It might use a keyword that isn't part of JSON Schema, or go over schema limits that are tighter on Claude 5.5 and earlier models. The Claude API gives no up-front error for this, and a refusal is simply returned without another attempt. The same outcome follows a refusal after schema-mismatched output. Both cases apply, streamed or not, when the requested or a fallback model is later than Claude 5.5, and they are limits of server-side fallback (beta) combined with structured outputs or strict tool use.